A pull request at a greenhouse-automation firm has been on hold for a week. It bumps the `Anthropic` package by one minor number in the service that has Claude explain sensor readings to growers, and the reviewer fears it will shift requests onto a different revision of the Claude API in peak season.

That particular fear does not apply. The Anthropic C# SDK ties the API version, the revision each request uses, to its major version: whichever API version was current at that major release is the one used. Minor and patch updates leave the major number alone, so the API version stays put. All 13.x releases, for instance, share the `2026-10-21` that 13.0.0 introduced.

The SDK's own code is a separate matter. A minor release can still break compatibility in undocumented internals or in ways not expected to affect most users, so the bump deserves a test run.